**Passing a Claude Doc to a partner app such as Canva**

To hand a Claude Doc over to Canva or another partner app from Claude Desktop, first open the doc on its own page, then open the Share menu. The entries to look for there are the Send to options, which the desktop app introduced on 2026-10-29 with release v4.4212.0.